**Does choosing Google Cloud Storage over Amazon S3 change what Anthropic can touch in our EFS bucket? I mean Transcripts, cases, and our replies.**

The limits on those three are the same for both bucket types. With Enterprise Frontier Safeguards (EFS, in beta), Anthropic can read two of them in your bucket: Safety Cases, and the Safety Case Responses that your team writes in reply.

Anthropic's identities can't read your Transcripts, which are the readable copies of prompts and responses. They also can't write Safety Case Responses or change the ones you have written.

What differs is the mechanism. On Amazon S3, Anthropic reads cases and responses through the review role, one of the roles in your own account. On Google Cloud Storage, Anthropic's access to the bucket comes from grants that you make to its accounts.